An email-drafting tool for real estate agents grabs the first item of each Claude API reply and reads its text. The developer wrote it assuming that every piece of a reply is text, and wonders whether that shortcut is safe.

It isn't. In the Anthropic Python SDK, `response.content` from `client.messages.create` is a list of content block objects, each one a typed piece of the reply. The kinds include `TextBlock`, `ThinkingBlock`, `ToolUseBlock` and others. Since the list can hold different kinds, the code should check `.type` before touching `.text`:

```python
import anthropic

client = anthropic.Anthropic()
response = client.messages.create(
    model="claude-opus-5-6",
    max_tokens=16000,
    messages=[{"role": "user", "content": "Draft a viewing reminder."}],
)
for block in response.content:
    if block.type == "text":
        print(block.text)
```

The loop visits every block, prints those whose `type` equals `"text"`, and skips the rest, wherever in the list the text sits.